**Lusha plugin for Claude: what's included?**

Six components appear under "What's included" on Lusha's listing in the Claude marketplace:

- `enrich-contact` looks up one person's verified phone numbers, email and company context.
- `lookalike-prospect` finds companies or contacts similar to a set of references.
- `outreach-research` builds a reusable outreach positioning brief.
- `outreach-sequence` drafts personalized B2B outreach for contacts you already have.
- `prospect` builds a targeted list of contacts or companies from Lusha.
- `save-or-export` saves results to a Lusha Workspace table or exports them to your CRM.

All six belong to the one plugin, which connects Claude to Lusha's B2B database and sales intelligence platform.